**Self-check quiz: extended thinking rules by Claude model**

Extended thinking in the Claude API is configured through the `thinking` request parameter, and `output_config.effort` sets the effort level. Answer each question before reading on.

**1. A translation job on Claude Sonnet 5.6 sends `thinking: { type: "disabled" }` with effort `low`. Does the low effort make this valid?**

No. Thinking is always on for Claude Sonnet 5.6, as it is for Claude Opus 5.6 and Claude Opus 5.5. The `disabled` type gets a 400 whatever the effort, and so does a thinking budget. The job should drop that setting and steer depth with `output_config.effort`.

**2. The same body goes to Claude Opus 5. What changes?**

It is accepted. Claude Opus 5 thinks by default, yet it allows `{ type: "disabled" }` when effort is `high` or lower.

**3. Someone then raises effort to `max` on that Claude Opus 5 request and leaves thinking disabled. What comes back?**

A 400. Disabled thinking cannot be paired with `xhigh` or `max` on Claude Opus 5.

**4. How many thinking modes does Claude Haiku 5.5 offer?**

One. It supports adaptive thinking only, which is on by default. Supplying `budget_tokens` to Haiku 5.5 produces a 400.

**5. An older Claude model is called with `max_tokens: 4000`. Which of 800, 2000 and 4000 is a legal N in `thinking: {type: "enabled", budget_tokens: N}`?**

Only 2000. The fixed budget that older models use has a floor of 1024, which excludes 800, and it must be less than `max_tokens`, which excludes 4000.